Rene Hangstrup Møller, who won the Most Creative Use of Opus 4.7 prize at Anthropic's Built with Opus 4.7 Claude Code hackathon with Virtual Puppet Theater, advised other hackathon builders to plan time for creating the demo video. "It takes way longer than you think to produce a 3-minute video," he said. He went up against the hackathon deadline while using Claude and Hyperframes to create and edit his own video for the project.